**We're studying an implantable device. What should the protocol say about people who leave the trial, according to the NIH/FDA template in anthropics/healthcare?**

For studies of implantable devices, Section 7.2 of the NIH/FDA clinical trial protocol template calls for a discussion of any pertinent information that will be provided to withdrawn or discontinued participants. Four examples are given: whether and how the device can be removed, how to replace batteries, how to obtain replacement parts, and whom to contact. These items are illustrations, so the protocol should cover whatever information is pertinent to your device. Section 7.2 is titled Participant Discontinuation/Withdrawal from the Study.